Playground is a plugin listed in the Claude marketplace at claude.com/marketplace/plugins/playground. It generates interactive HTML playgrounds, which are self-contained explorers delivered as a single file. A playground combines three parts: visual controls that the user adjusts, a live preview panel, and a prompt output written in natural language. The prompt output comes with a copy button that takes one click.